**Will Claude Code ping me when a background task is done? And if so, is my `/loop` session going to spam me after every run?**

Yes to the first, no to the second. While agent view (`claude agents`, research preview) is open, Claude Code notifies you through your configured terminal notification channel at three moments for a local background session: when it starts needing your input, when it finishes, and when it fails.

Sessions that run on a schedule, `/loop` sessions among them, follow a narrower rule and notify only when they need your input. These notifications depend on agent view being open, so keep it running if you're counting on them.